**Q: Isn't AI training all about one person chatting with one assistant? My whole team is starting to work with agents, and I'm assuming there's nothing for that.**

Claude Academy does cover the team case. "Building effective human-agent teams" sits among the starting points of the AI Fluency collection and is marked as beta. It frames the change as a move from single-player AI to multiplayer AI, explores the benefits of that move, and teaches how to prepare your team for the shift. Keep its beta status in mind when you recommend it to colleagues.